End-customer eligibility for zero data retention (ZDR) on Claude Platform is settled at first service. An end customer, meaning a customer of the company building on Claude, who was eligible when that company first served them with ZDR keeps the status even after Anthropic takes them off its eligibility list. The exception is when Anthropic tells the company otherwise. Claude Opus 5.6 measures first service differently: the customer must be eligible the first time they're served with ZDR on or after February 1, 2027.